Lena is about to restrict plugin MCP servers to a short list of URLs in Claude Desktop on 3P. She manages tooling for a construction firm, and she has started copying the company's own servers into the list for fear of locking them out of Code sessions.

That copying isn't needed to keep them loading. The `allowedPluginMcpServers` URL list governs servers from marketplace plugins and plugins that users install themselves. With the key set, the organization's managed servers, defined in `managedMcpServers`, still load. So do the servers from the organization plugins directory.

Lena does need to check a second key. If `isLocalDevMcpEnabled` is also `false`, the `.mcpb` and `.dxt` files in the organization plugins directory don't start. Any in-house server packaged in those formats would be missing from Code sessions under that combination.